**The `match` block of a federation rule for Entra Workload Identity on AKS**

The `match` block of an Anthropic federation rule states what a Microsoft Entra token must carry to be exchanged for a Claude API access token. For Azure Kubernetes Service (AKS) workloads it checks `oid`, the managed identity's object ID, and `tid`, the tenant ID. With v2.0 tokens, `audience` is the client ID of the app registration representing the Claude API audience (the `<APP_ID>` GUID). Copy it exactly from `aud` in a decoded token.

```json
"match": {
  "audience": "<APP_ID>",
  "claims": {
    "oid": "9f8e7d6c-1a2b-3c4d-5e6f-...",
    "tid": "<TENANT_ID>"
  }
}
```